A freelance copywriter who handles search rankings for local shops asks whether anyone in her trade has managed to package their knowledge for an AI agent and find an audience. Andrew Qu, Vercel's Chief of Software, described such a case to Anthropic. Some of his favorite agent skills, he said, come from a marketer who had never written a line of code until he got his hands on Claude Code. That marketer then wrote a skill covering everything he knows about marketing: SEO, audits, backlinks, and when to look for what. Qu said the author had a couple of skills in the top 100 on skills.sh, the registry Qu built for discovering and installing skills, and was one of the few authors who isn't a developer-tools or framework person.